By December, engineering manager Yusuf can barely recall what one of his developers shipped in March. He wants her review to rest on real work instead of his memory of the last few weeks, and that work is logged in the team's ticketing tool.

Anthropic's human-resources plugin can draw on that record through its `performance-review` skill, provided a project tracker connector is connected. The skill's placeholder for this kind of tool is `~~project tracker`. With it connected, the skill tells Claude to pull completed work and contributions for the review period, and to reference specific tickets and project milestones as evidence.

Yusuf runs `/performance-review manager` with the developer's name. The manager review template asks for strengths with specific examples and for specific observations on each goal, and tickets and milestones can supply those. If no tracker is connected, he provides the details himself.